**My Managed Agents stream in Rust misses the start of the run. Doesn't it replay everything?**

*I send the user message, then call `stream`. I assumed a new stream starts from the beginning of the session.*

It doesn't. The event stream of a Claude Managed Agents session (beta) delivers only events that occur after you open it, so anything emitted between your send and your `stream` call never reaches that stream. Reverse the order: open the stream, send the message, then pull events with `try_next()` and `match` on each one.

```rust
use anthropic::types::beta::sessions::events::{
    BetaManagedAgentsEventParams as UserEvent,
    BetaManagedAgentsStreamSessionEvents as Event, EventSendParams,
};

let events = client.beta().sessions().events();
let mut stream = events.stream(&session.id).await?;

let message = UserEvent::user_message("Write a script that prints the first 20 primes");
events
    .send(EventSendParams::builder().session_id(&session.id).events([message]).build())
    .await?;

while let Some(event) = stream.try_next().await? {
    match event {
        Event::SessionStatusTerminated(_) => break,
        _ => {} // handle messages, tool calls and idle events here
    }
}
```